A monitoring specialist at a university connects her collector to the department's Claude apps gateway, and the Claude Code metrics don't get in. Her collector accepts only running totals, known in OpenTelemetry as cumulative metrics, and she expected the gateway to adapt the data on the way through.

Claude Code sends delta metrics by default, and the Claude apps gateway relays them without converting them. The change has to happen where the sessions run: set `OTEL_EXPORTER_OTLP_METRICS_TEMPORALITY_PREFERENCE` to `cumulative`.

For terminal sessions, she adds it to the `env` block under a gateway policy's `cli` or `code` key:

```yaml
env:
  OTEL_EXPORTER_OTLP_METRICS_TEMPORALITY_PREFERENCE: cumulative
```

Cowork sessions that run on the user's machine, and Code tab sessions under a `cli` policy, read it from the machine's client-side managed settings instead. Setting it there also calls for `parentSettingsBehavior: "merge"` in that machine's highest-priority source.